`lesson.json` is the file that holds a lesson's material in Anthropic's `k12-lesson-plan-creation` skill. For social studies, the parts of the lesson plan become its `sections` array. The template's formatting hints map to block types for the renderer: blockquotes become `callout` blocks, bold labels become `labeled` blocks, and lists become `bullets`.